`baseUrl()` on `FoundryBackend` reports the address that requests are sent to in the Claude API Java SDK release for API version `2026-10-21`. The value has two possible origins: the base URL you set, or the URL built from the resource. Whichever applies, it ends in `/anthropic`. The method replaces `getBaseUrl()`, which this release removes from `FoundryBackend`.

```java
backend.baseUrl(); // ends in /anthropic
```